The Claude Sonnet 5.5 System Card documents Claude Sonnet 5.5 in detail and is published at https://www.anthropic.com/document/claude-sonnet-5-5-system-card. It is distinct from the Claude Sonnet 5 System Card, which covers Claude Sonnet 5 and is published at https://www.anthropic.com/claude-sonnet-5-system-card. Each card is about one model, and only the Sonnet 5.5 address has `/document/` between the host name and the card name.